Midway through a test, a genealogy research helper could no longer open the family files it usually works with. The developer had given that run one new tool and assumed it would be added on top of the agent's existing set.

Session overrides in Claude Managed Agents (beta) do not add to anything. When a session is created with an `agent_with_overrides` object, each field given a value replaces the agent's value in full; overrides never merge with the agent's configuration. A `tools` list holding only the new tool leaves the session with only that tool.

To grant an extra tool, put the complete set in `tools`: everything the agent already has that the session should keep, plus the addition. The create response's `agent` object shows the configuration after overrides, which makes a missing tool easy to spot. To keep the agent's tools unchanged, omit `tools`.